Every morning the chat tool that Kwame built for a hospital's facilities team works well, and by mid-morning its calls to Zoom start failing with "Token expired". According to the Team Chat troubleshooting guide in the Zoom plugin for Claude, part of Anthropic's knowledge-work-plugins repository, Zoom user access tokens expire after 1 hour, so a long-running app outlives its token. The guide's fix is to implement token refresh: catch the error, use the refresh token to obtain a new access token, and retry the request with the new one. Its sample code is:

```javascript
// Implement token refresh
if (error.message.includes('token expired')) {
  const newToken = await refreshAccessToken(refreshToken);
  // Retry request with new token
}
```

Kwame fills in the retry where the comment stands, sending the failed request again with `newToken`.